Overlapping credentials that don't trigger `409` are accepted by the Claude Tag API (beta, Claude Enterprise only), and two consequences follow. If more than one credential matches Claude's request, Claude Tag picks whichever ranks first in the order of precedence; among credentials at the same level, the choice isn't yours to make. If an allow entry matches the same request as a credential, the request can lose its credential in some channels. Avoid adding an allow entry for requests that a credential already handles.